`baseline_diff.py` is run by the `modernize-verify` command of Claude Code's code-modernization plugin for a same-stack uplift, with `$system` as the system name:

```
python3 "${CLAUDE_PLUGIN_ROOT}/scripts/baseline_diff.py" analysis/$system/BASELINE.md --junit <results folder>
```

A test that pins the old version's behavior and fails on the new one is a difference, not a test bug. A person decides each case: fix the code, update the test, or approve it in a table headed "Approved differences" (`| Test | Reason |`) in `BASELINE.md`. Claude never edits or approves.